A developer of a sales-call rehearsal tool plans to delete the transcript table now that Claude's server can hold the conversation. The idea is to check each response for confirmation that the turn was saved and keep nothing locally.

No such confirmation exists. With message threads, the Messages API beta (header `message-threads-2026-08-12`) that keeps a conversation on the server for a short time, neither a create response nor a continue response says whether the API stored that turn. The tool learns the answer only on the next continue request, which returns a 404 `thread_not_found` error if the thread can't go on.

The application therefore remains the source of truth. It keeps a copy of every message, and it ships with a replay path from the first release: code that resends the full conversation, `system` and `tools` in a new create request.